**Q: My habit has always been that when a model is weak at something, I keep rewriting the prompt until it copes. Is that the right way to deal with Claude's limitations when building on the Claude API?**

Claude Academy's "Building with the Claude API" course teaches a different principle: when the model has limitations, extend its capabilities through tools rather than trying to work around those limitations in your prompts. Tools, meaning capabilities you build and give to Claude, bridge the gap between what Claude can do naturally and what your application needs.

The course's reminder project shows this in practice. It identifies three gaps: knowing the exact time, adding durations to dates, and setting reminders. Each gap gets its own custom tool: get the current date time, add duration to date time, and set a reminder.